A dental-supply wholesaler's developer has a split setup on his Windows PC. He signed in to the Claude API from a Linux terminal on that machine, yet he launches his order-email drafting program from the Windows side, and the program doesn't pick up the sign-in.

On Windows, `ant`, the Claude API's command-line tool, can be installed inside Windows Subsystem for Linux (WSL) with the curl script:

```bash
curl -fsSL https://platform.claude.com/install/ant.sh | sh
```

Signing in with `ant auth login` stores credentials locally. When that sign-in happens inside WSL, the application code should run inside WSL as well, so that it finds the sign-in. The fix for this developer is to start his program from the WSL terminal where he installed `ant` and logged in, keeping the CLI, the login and the code on the same side.